**For a `kubectl apply` install of the Claude Enterprise MCP tunnel, which file do I edit, and what do I run afterward?**

Edit `values.yaml`. From the directory that holds it, render the chart with the version and digest that you verified:

```bash
helm template mcp-tunnel \
  oci://us-docker.pkg.dev/anthropic-public-registry/charts/tunnel:<chart-version>@<chart-digest> \
  -n mcp-tunnel \
  -f values.yaml > rendered.yaml
```

Deploy the output with `kubectl apply -f rendered.yaml`, or through Kustomize if that's what you use. Finally, watch the rollout:

```bash
kubectl -n mcp-tunnel rollout status deployment/mcp-tunnel
kubectl -n mcp-tunnel get pods -l app.kubernetes.io/component=gateway
```

Swap in your install name if it differs from `mcp-tunnel`. Review egress policy or other `networkPolicy` edits before applying, because they reach running pods immediately.